**`taskId` and the seed state in `CreateTaskResult` (MCP Tasks extension)**

`taskId` is the stable identifier that a client takes from a `CreateTaskResult`, the response a server sends when it will process a request asynchronously. The client passes it in every later `tasks/get`, `tasks/update` and `tasks/cancel` call. The task inside `CreateTaskResult` is the seed state. Its status is typically `working`, though not necessarily. These definitions come from SEP-2663, the Model Context Protocol (MCP) Tasks Extension proposal created 2026-04-27, which has Final status and defers to the current specification for authoritative requirements.